# How to Prepare a Skill for Serving over MCP

These steps follow the Model Context Protocol (MCP) Skills Extension as designed in SEP-2640 (created 2026-04-23). A skill served this way MUST conform to the Agent Skills specification.

**1. Create a directory with `SKILL.md` at its root.** A skill is a directory, and the root-level `SKILL.md` is mandatory.

**2. Start `SKILL.md` with YAML frontmatter.** The file MUST begin with it, and the frontmatter needs at least `name` and `description`, as the Agent Skills specification defines them. The value of `name` is the skill name.

```markdown
---
name: git-workflow
description: Steps for branching, committing and opening pull requests.
---

Create a branch before making changes.
```

**3. Add supporting material if the workflow needs it.** A skill MAY hold further files and subdirectories, such as references, scripts, examples and assets. A skill with only `SKILL.md` is also valid.

```
git-workflow/
  SKILL.md
  references/branching.md
  scripts/check.sh
```

**4. Expose each file as its own MCP resource.** The conventional URI scheme is `skill://`, and clients may read a skill directly by its URI. The layout above yields three file resources:

```
skill://git-workflow/SKILL.md
skill://git-workflow/references/branching.md
skill://git-workflow/scripts/check.sh
```

**5. Decide whether to offer directory listing.** The optional `resources/directory/read` method returns the direct children of a directory resource. It gives an agent scoped navigation of a skill's supporting files. Because it lists direct children only, reading the root of this skill shows `SKILL.md` and the two subdirectories, and `branching.md` appears when the agent reads the `references` directory.